Every night, a Managed Agents session drafts grading feedback for a coding bootcamp, and a separate service answers student questions through the Messages API. To see what ran, the developer has been pasting timestamps from print statements into a spreadsheet.

OpenTelemetry on Claude Platform replaces that habit without any change to her code. The Claude API can emit a span for each model request and for each tool use that it runs, and the traces cover both Messages API requests and Managed Agents sessions.

Spans start flowing once she adds a *destination*, which tells the API the OTLP endpoint of her observability platform and how to authenticate with it. She then views the spans in that platform. After delivery, the service she chose holds the data, outside Anthropic, under its own retention and access controls.